A real-estate listing agent has Claude work through property portals and a desktop photo catalog. To slim down long sessions, the developer sometimes strips all the screen captures out of the conversation before the next request, and conversation history that used to come from cache stops doing so.

This matches how prompt caching behaves with the Claude API's computer use and browser use toolsets: screenshot presence affects the messages cache. More generally, switching between images present and images absent invalidates that level.

The cache is a prefix hierarchy, `tools` → `system` → `messages`, and a change invalidates its own level plus whatever follows. Messages come last, so this change doesn't reach the tools or system levels. Toolset definitions cached by putting `"cache_control": { "type": "ephemeral" }` on the toolset entry stay valid. To keep the messages cache too, the developer avoids flipping between requests with screenshots and requests without.